The GitHub handles @dsp and @dsp-ant belong to David Soria Parra (DSP), @localden belongs to Den Delimarsky, and @sambhav belongs to Sambhav Kothari. The first two are with Anthropic and the third is with Bloomberg. In the Model Context Protocol (MCP) project, these three people are the initial Leads of the MCP Infrastructure Working Group.